`$env:ANTHROPIC_BASE_URL = $null; ant auth logout` is the PowerShell form of a safe logout from the Anthropic CLI (`ant`). PowerShell has no `env` command, so the line clears the variable first and then signs out:

```powershell
$env:ANTHROPIC_BASE_URL = $null; ant auth logout
```

Clearing it keeps the tokens, which `ant` 2.9.0 and later revoke at logout, from reaching a proxy or gateway named in `ANTHROPIC_BASE_URL`. Run the line in a new window, because it clears the variable in the window where it runs.